A developer sets `CLAUDE_CODE_USE_BEDROCK=1` and `ANTHROPIC_BASE_URL` together, then finds no gateway models added to Claude Code's `/model` picker. The provider variable is the reason: with any `CLAUDE_CODE_USE_*` variable present, Claude Code never asks the gateway for its model list. The same happens with no `ANTHROPIC_BASE_URL` value, or with one aimed at `api.anthropic.com`. The feature being blocked is gateway model discovery, which is limited to Anthropic Messages format gateways and must be switched on through `CLAUDE_CODE_ENABLE_GATEWAY_MODEL_DISCOVERY=1`.